Eight supporting references are available to Claude in the partner-built Zoom plugin, and all of them are reserved for use after a workflow has been selected. They are `general`, `rest-api`, `meeting-sdk`, `video-sdk`, `webhooks`, `websockets`, `oauth` and `zoom-mcp`. Both the list and the rule about timing are set out in the plugin's default entry skill, kept at `partner-built/zoom-plugin/skills/start/SKILL.md` in anthropics/knowledge-work-plugins and named `start`.